**Q: When I kick off a tool use exchange with Claude on Amazon Bedrock, do I just send the user's question like normal, or does something else have to go along with it?**

Something else goes with it. The first step of tool use is called the initial request, and in it your server sends Claude two things: the question, and instructions on how to get extra data. For a weather question, that means including details on how to retrieve current weather data. In code, the component tied to this step is a JSON schema specification, which you include with your request. After receiving the question and those instructions, Claude can analyze the question and ask your server for the external data it needs.